The Role Summary is the opening part of the interview guide recommended by the job-post-builder skill in Anthropic's small-business plugin. It is a single paragraph. Its job is to remind interviewers what the company is hiring for and why. It also says which stage of the hiring process the guide covers, for example a phone screen or a full loop.